A developer building a desktop assistant connects it to several Model Context Protocol (MCP) servers at once. She has written her own bookkeeping to track which tool belongs to which server, and she wonders whether the community is considering the problem from a security angle.

The MCP Security Interest Group has it on its current discussion agenda under the name "Tool identity across servers". Its status is open, and no champion is assigned to it. The group, the first stop for MCP-specific security topics, vets proposals and routes validated work to the Working Group or SEP that owns it. Membership is open to anyone, so she can describe her case in the `#security-ig` channel on the MCP Contributors Discord and add it to the agenda of the monthly 45-minute forum call.